# Troubleshooting: the wrong ID passed to a workspace sub-service (Anthropic Go SDK, beta)

**Symptom.** Code written against `client.Beta.Organization.Workspaces` in the Anthropic Go SDK (`anthropic-sdk-go`) compiles, but it passes a workspace ID to a method that acts on one member, one service account or one rate limit.

**Cause.** These beta methods have two IDs in their URL and only one string argument in their signature. That positional string is the ID of the individual item, which comes last in the path. Because every ID is a Go `string`, the compiler cannot notice the swap.

**Check each call against this table.**

| Methods | Path after /v1/organizations/workspaces/{workspace_id} | String argument |
|---|---|---|
| `RateLimits.Update` (POST) | /rate_limits/{rate_limit_id} | `rateLimitID` |
| `Members.Get` (GET), `Update` (POST), `Remove` (DELETE) | /members/{user_id} | `userID` |
| `ServiceAccounts.Get` (GET), `Update` (POST), `Remove` (DELETE) | /service_accounts/{service_account_id} | `serviceAccountID` |
| `RateLimits.List` (GET) | /rate_limits | `workspaceID` |

A params struct follows the string in every case.

```go
var lp anthropic.BetaOrganizationWorkspaceRateLimitListParams
limits, err := client.Beta.Organization.Workspaces.RateLimits.List(ctx, workspaceID, lp)

var up anthropic.BetaOrganizationWorkspaceRateLimitUpdateParams
limit, err := client.Beta.Organization.Workspaces.RateLimits.Update(ctx, rateLimitID, up)

var gp anthropic.BetaOrganizationWorkspaceMemberGetParams
member, err := client.Beta.Organization.Workspaces.Members.Get(ctx, userID, gp)
```

**Confirm the result types.** `limits` is a `*pagination.PageCursor[anthropic.BetaWorkspaceRateLimit]` and `limit` is an `*anthropic.BetaWorkspaceRateLimit`. Member `Get` and `Update` produce `*anthropic.BetaWorkspaceMember`, and member `Remove` produces `*anthropic.BetaOrganizationWorkspaceMemberRemoveResponse`. For service accounts, `Get` and `Update` produce `*anthropic.BetaServiceAccountWorkspaceMember`, and `Remove` produces `*anthropic.BetaOrganizationWorkspaceServiceAccountRemoveResponse`.